**I've never set up caching with the Claude API, and I have a pile of questions: how do I turn it on, how long does cached stuff last, and how do I check what's happening? Do I need to hunt through several pages?**

One page handles all three. The Claude Platform prompt caching documentation at platform.claude.com/docs/en/build-with-claude/prompt-caching covers setup, cache lifetimes and diagnostics, which line up with your questions in that order. Prompt caching reduces what you spend on repeated context without affecting quality. If a person waits between turns in your app, Anthropic advises counting the gaps between your requests before picking a cache duration. Cache read prices differ by model, so check the rate for the model you use.